# How Claude Desktop opens an SSH connection

An SSH session in Claude Desktop runs Claude Code on a remote machine, such as a dev box or a cloud VM, while you work in Desktop on your own computer. To reach that machine, Desktop runs the `ssh` program installed on your computer, except in some cases on Windows. Your SSH config, keys, SSH agent, and jump host therefore all take part in the connection.

## Host entries

A `Host` entry is a named block of connection settings in `~/.ssh/config`. Typing its name in the **SSH host** field makes Desktop connect with that entry's settings, including `IdentityFile`, `CertificateFile`, `ProxyCommand`, and `ProxyJump`. Kerberos sign-in is available as well, provided your SSH config turns it on for the remote machine.

## The Windows exception

On Windows, when you sign in with a Claude account, Desktop can use a built-in SSH client in place of `ssh`. An installation from the Microsoft Store is one example of when this happens. Setups such as `ProxyJump`, Kerberos, and SSH certificates (`CertificateFile`) then require you to connect through Microsoft's OpenSSH client.

## Differences from a terminal

Two behaviors separate Desktop's connection from an `ssh` command typed in a terminal:

| Feature | What Claude Desktop does |
| - | - |
| Agent, port, and X11 forwarding | Turns them off on its connection to the remote machine |
| `RemoteCommand` | Skips it |

The second row matters to anyone who relies on `RemoteCommand` to enter a container after login, because Desktop doesn't run that command when it connects.